**Seven building blocks of a plugin slash command**

A slash command shipped in a Claude Code plugin often needs to run a script, load a configuration file, follow a template, hand work to an agent, draw on a skill, check its argument, or confirm that a required file is present. Those seven needs match the seven patterns named plugin script execution, plugin configuration loading, plugin template usage, agent invocation, skill reference, input validation and resource validation. They are collected under "Common Patterns Summary" in `examples/plugin-commands.md` of the plugin-dev plugin's command-development skill, in the anthropics/claude-plugins-official repository.